**Lecture notes: the life of a single advisor consultation**

Most of the tokens in a request that uses the Claude API advisor tool come from the executor, the faster, lower-cost model set as the request's top-level `model`. At planning moments the executor consults the advisor, a higher-intelligence model that supplies strategic guidance in the middle of generation. The tool is server-side and in beta. Its type is `advisor_20260301` and its name is `advisor`.

Take a `claude-haiku-4-5` executor with this tool entry:

```json
{
  "type": "advisor_20260301",
  "name": "advisor",
  "model": "claude-opus-5-5",
  "max_tokens": 1000,
  "caching": {"type": "ephemeral", "ttl": "1h"}
}
```

**The advisor's prompt.** Because the definition sets `max_tokens`, the server emits a remaining-tokens budget block into the prompt that Claude Opus 5.5 receives. The purpose of the block is to let the advisor shape its output toward the cap, which here is 1,000 tokens of thinking plus text for this call.

**The cache.** The call writes a cache entry for the advisor's prompt at the configured TTL (time to live), one hour in this example. Later advisor calls in the conversation read the stable prefix. Only two TTL values exist, `"5m"` and `"1h"`, and `"5m"` is the default.

**The advice.** If the advisor's output reaches the cap anyway, the advice that Claude Haiku 4.5 sees has a truncation note appended to it, and the result block carries `stop_reason: "max_tokens"`.

Both models are therefore told about the limit, at different moments: the advisor gets a budget in its prompt, and the executor gets a note only when the cap was hit.